Managing invites, workspaces, users or API keys with an Admin API key is attributed to a dedicated actor in the Claude Compliance API Activity Feed. The actor identifies the key through `admin_api_key_id` and also includes the `user_agent` and `ip_address` fields. To pick out these management actions by an organization admin, look for activities whose `actor.type` equals `admin_api_key_actor`.